An apprentice sent to gather evidence on a stopped machine comes back with little: old tickets that say only "fixed," "repaired" or "OK now," and a photo too murky to settle anything. He worries that Claude will build a confident answer on it anyway.

The breakdown-diagnosis skill in Anthropic's Claude for Manufacturing plugin gives Claude a rule for each kind of weak evidence. When close-out notes, the free text technicians write on finishing a work order, are terse or useless, Claude reports the coverage honestly rather than over-reading them. When photos are ambiguous, it describes what is visible and names what cannot be told apart from the image.

Thin evidence can also leave two explanations level. If the evidence supports two candidate causes equally, the skill tells Claude to present both and not to break the tie artificially.